Tomás maintains a lab's data-processing code, which has grown for years alongside a folder of requirements and design notes. He wants to start working from a proper specification, but he does not want to discard those documents or leave the existing code and tests unconnected to it.

SpecSheriff, a Claude marketplace plugin for spec-anchored development, has a skill for projects in this position, named spec-adopt. It does two jobs. First, it turns a project's existing documents, such as a specification, requirements or design notes, into nodes, the units that make up a SpecSheriff specification. Second, it binds the project's existing code and tests to the rules using what the plugin calls SpecTags. For Tomás, spec-adopt means the old notes become nodes of the specification, and the code and tests he already has are attached to its rules through SpecTags.